A name, a model, a system prompt and a list of tools make up a minimal agent in Claude Managed Agents. For a coding helper these might be `'Coding Assistant'`, `'claude-opus-5-6'`, a one-line prompt and the agent toolset. PHP code hands all four to `$client->beta->agents->create()`, then reads `$agent->id` and `$agent->version` from the result. The ID is stored and reused, because the agent persists. In the code, `$toolset` is a previously built `BetaManagedAgentsAgentToolset20260401Params` object.

```php
$agent = $client->beta->agents->create(
    name: 'Coding Assistant',
    model: 'claude-opus-5-6',
    system: 'You are a helpful coding assistant.',
    tools: [$toolset],
);
$agentId = $agent->id;
$agentVersion = $agent->version;
```